**Q: I just added the Commercial Legal plugin. How does it learn how our team handles contracts? Do I have to write all that up myself?**

The plugin has a skill for this. Run `/cold-start-interview`, and Claude interviews you to learn your commercial contracts practice. From that interview it writes your team practice profile. The profile matters for other work in the plugin: `/escalation-flagger` follows the escalation matrix in the practice profile when it routes a contract issue to an approver. Both skills ship with Commercial Legal, along with `/review`, the skill used for contract redlining in Claude Cowork.